The Claude Opus 4.8 Build Day hackathon was a 12-hour event that Anthropic held in San Francisco on June 13, 2026, for founders and builders. It drew more than 1,500 applications, and 310 people took part, many of them traveling from around the world. Each participant received $500 in credits and had one day to turn an idea into a working demo using Claude Opus 4.8.